**Worked example: keeping weekday evenings free with quiet hours in Claude**

Priya uses Claude on a Max plan and wants Monday, Wednesday, and Friday evenings for running practice. She decides to use quiet hours, an optional Claude control that adds light friction during windows a person has set aside for something else. Quiet hours are in beta on Free, Pro, Max, and Ultra plans, so her plan is covered.

**Setting the window.** Quiet hours are set in Claude on the web or in Claude Desktop, so Priya opens Claude Desktop. She goes to Settings > Wellbeing, which in the older Settings layout is called Settings > Time and focus. Under Quiet hours she clicks Monday, Wednesday, and Friday, then chooses the start and end times that bracket her practice on those days.

**Meeting the reminder.** On Wednesday evening she opens Claude Mobile on her phone. Although she configured the setting on her computer, it applies across the web, Claude Desktop, and Claude Mobile, so she sees a reminder that she set this time aside. She puts the phone away and comes back later.

**Going ahead anyway.** On Friday, practice is rained out and she wants help with a cover letter. The reminder appears again when she opens Claude. This time she chooses "Continue" and proceeds, because quiet hours don't block access.

**Dropping a day.** A month later the Friday sessions end. Priya returns to Settings > Wellbeing and clicks Friday to deselect it, which removes quiet hours from that day and leaves Monday and Wednesday selected.